**I put `pluginSuggestionMarketplaces` in my `~/.claude/settings.json`. Right file? And what happens if nobody sets it?**

That's the wrong file. In Claude Code, `pluginSuggestionMarketplaces` has managed scope only, so it belongs in the settings your organization deploys, not in user, project or local settings. Its value is an array of marketplace names, naming the marketplaces whose plugins may appear as install suggestions. In `managed-settings.json`:

```json
{
  "pluginSuggestionMarketplaces": ["acme-corp-plugins"]
}
```

The default is unset, in which case no marketplace-declared suggestions surface. You may still see some plugin tips, because built-in tips for Anthropic's plugins can appear with any value of this key.